**I added `fallbacks` to my retry as a safety net and it broke**

*The idea was to redeem the credit token and still have a backup if the second Claude model refused too.*

That pairing isn't allowed. With fallback credit (beta, header `fallback-credit-2026-07-01`), a retry that sends the token from a refusal must not set `fallbacks`. The API answers with a 400 `invalid_request_error`:

```text
fallback_credit_token: cannot be combined with `fallbacks`
```

Remove `fallbacks` from the retry and send it again with the token. If shared request-building code adds `fallbacks` for you, make it skip that field whenever a token is attached. The token expires after 5 minutes, so the corrected retry has to go out within that window.